# Design note: preventing a second send of a Linked billing refresh token

In Linked billing (Claude Platform OAuth, beta), each refresh of a customer's OAuth access token replaces the refresh token that was sent. If the replaced token reaches `auth.claude.com` again after 30 seconds, the customer's connection ends. Anthropic's Python refresh sample is designed around that hazard. Its entry point, `refresh_connection(connection_id, *, force=False)`, runs from a schedule and returns `(access_token, expires_at)`.

**Concurrent callers.** Each connection gets a `threading.Lock` from `defaultdict(threading.Lock)`. The function holds it from loading the stored tokens until the new ones are saved. It protects one process only, so several replicas need a lock that they all share, which you supply.

**Crashes.** A process can stop after sending the token and before storing the answer. The function therefore saves the record with `on_hold=True, hold_reason="lost"` before the token leaves the process. A hold means that the refresh token might have been used.

**Order of checks.** The hold test comes first:

```python
with connection_locks[connection_id]:
    tokens = load_tokens(connection_id)
    if tokens.on_hold:
        raise hold_error(connection_id, f"Reason: {tokens.hold_reason}.")
    if not force and tokens.expires_at - time.time() > REFRESH_MARGIN_SECONDS:
        return tokens.access_token, tokens.expires_at
```

Here `connection_locks` is the lock dictionary, `load_tokens` reads your secret store, and `hold_error` builds a `RefreshOnHoldError`. `REFRESH_MARGIN_SECONDS` is 600, so a token with more than 10 minutes left comes back unchanged. Passing `force=True` skips that margin and refreshes early, but it doesn't bypass a hold: a held record raises without sending anything.

**The caller's contract.** `RefreshOnHoldError` says that the refresh token must not go out again. Catching it in order to retry is wrong, because resending can end the customer's link.